A gateway serving Claude Desktop single sign-on should accept a bearer token only if the organization's Microsoft Entra tenant issued it for the registered application. On LiteLLM, that takes a public key URL, an audience, and an issuer, with `oid` as the claim that identifies the user. A master key, a database, and a LiteLLM Enterprise license must be in place. With the tenant and client IDs copied from Entra ID filled in, the values go into `config.yaml`, where `enable_jwt_auth` turns on JWT authentication:

```yaml
environment_variables:
  JWT_PUBLIC_KEY_URL: https://login.microsoftonline.com/YOUR_TENANT_ID/discovery/v2.0/keys
  JWT_AUDIENCE: YOUR_CLIENT_ID
  JWT_ISSUER: https://login.microsoftonline.com/YOUR_TENANT_ID/v2.0

general_settings:
  enable_jwt_auth: true
  litellm_jwtauth:
    user_id_jwt_field: oid
    enforce_rbac: true
```